When a Zoom integration breaks, the first tasks are to triage the problem and work out which layer is failing. Claude's Zoom plugin, in the repository `anthropics/knowledge-work-plugins`, has a slash workflow for this purpose. The example case in its README is webhook signature verification that works locally but fails in production, and the command that takes it is `/debug-zoom`:

```text
/debug-zoom My Zoom webhook signature verification fails in production but not locally
```